A chess-coaching site wants to tell Anthropic about a streamed game analysis that went wrong. Its logging line works for ordinary calls but records nothing useful for streamed ones, so the report has only a rough time of day.

The value to include is the request ID. The Anthropic TypeScript SDK copies it from the `request-id` response header into `_request_id` on the top-level object that most methods return, such as `client.messages.create()`. Nested objects don't have the property, and neither do messages built from a stream. For `client.messages.stream()`, the ID is `stream.request_id`, read in a `text` event handler or after `finalMessage()`:

```typescript
const params = {
  max_tokens: 1024,
  messages: [{ role: "user" as const, content: "Review this game" }],
  model: "claude-opus-5-6"
};

const message = await client.messages.create(params);
console.log(message._request_id);

const stream = client.messages.stream(params);
await stream.finalMessage();
console.log(stream.request_id);
```